The lookback window in Claude prompt caching limits how far backward the system searches for an existing cache entry. Its size is 20 blocks: at most 20 positions are checked for each `cache_control` breakpoint, and the breakpoint itself counts as the first. When the window holds no matching entry, checking stops. If the request has another explicit breakpoint, checking resumes from that one.